**Testing an MCP server built for Claude**

Testing a connector happens against the real Claude client, not a staging environment. For a developer building an MCP server for Claude, the work covers four activities: adding the server to Claude as a custom connector (one added by entering its URL), validating auth flows with the MCP Inspector, tunneling a local server, and preparing a test account for Verified review. Connecting and debugging from the Claude Code command line is also possible.